**Q: Sometimes my MCP server can't serve a resource until it gets more information from the client side. Is there a proper way to ask for it partway through a read?**

There is. In the Model Context Protocol (MCP) 2026-07-28 specification, a server MAY respond to `resources/read` with an `InputRequiredResult`, which signals that additional input is needed before the resource can be read. This follows the multi round-trip requests mechanism.

The client then retries the request with extra parameters. It includes `inputResponses`, and it also includes `requestState` if the server provided one. When the server supplied no `requestState`, there is none to send back. Client authors should expect that a `resources/read` call may return this result in place of the resource's contents.